A developer is debugging an application that runs on Base. A user reports a transaction that behaved oddly, and he wants to know which lookups Claude would have available if he asked it to help investigate.

Base belongs to the EVM protocol group in the BlockchainQuery plugin, alongside Ethereum, Arbitrum, Polygon, Optimism and 35+ more networks. BlockchainQuery, found in the Claude marketplace, lists nine EVM tools, the largest set for any protocol in its tool list:

```
evm_call
evm_get_balance
evm_get_block
evm_get_transaction
evm_get_receipt
evm_get_logs
evm_estimate_gas
evm_get_token_info
evm_call_contract
```

For his problem, the names that match are `evm_get_transaction`, `evm_get_receipt` and `evm_get_logs`. The others are named for balances, blocks, gas estimates, token information and calls. He needs no API key to use them, since BlockchainQuery works without keys or authentication.